When API code changes, its docs need to follow. A GitHub workflow can target that case with a `paths` filter on the `pull_request` event, listing `src/api/**/*.ts` and `src/routes/**/*.ts` and using the types `opened` and `synchronize`. Claude Code Action, Anthropic's GitHub action for PRs and issues, documents this pattern in its solutions guide as Documentation Sync on API Changes.

```yaml
pull_request:
  types: [opened, synchronize]
  paths:
    - "src/api/**/*.ts"
    - "src/routes/**/*.ts"
```